A long list of possible security problems has landed on Tomás, who leads a small engineering team at a logistics company. He suspects that some entries are false alarms, and he worries that quick patches for the genuine ones will go out without anyone checking that they work.

Both worries are addressed in the Claude marketplace listing for the AWS Continuum plugin, which describes it this way: "See which risks are real and drive each one to a tested fix." According to that listing, the plugin helps separate real security risks from the rest, and the end point for each real risk is a fix that has been tested. Validating and remediating risks are among the steps the listing names, alongside discovering and prioritizing them, and the work happens from a coding agent.

Tomás can read the listing at claude.com/marketplace/plugins/aws-continuum.